**In Claude Managed Agents, my primary agent delegated a task, yet the subagent's stream shows it as `agent.thread_message_received`. I expected "sent". Whose point of view do these names take?**

They take the viewpoint of the thread whose stream you are reading. In a multiagent session of Claude Managed Agents (beta), each agent works in its own session thread, and the two message-direction events are named relative to the stream that carries them. `agent.thread_message_received` means another thread's message arrived on this thread. `agent.thread_message_sent` means this thread sent a message.

Your delegated task reached the child, so the child's own stream correctly labels it `agent.thread_message_received`. On the primary thread, which is the session-level stream, a task going out to a subagent is `agent.thread_message_sent`. Any handler for these events should account for which stream delivered them.